Kenji's pet supply store had no salmon kibble for ten days last month because the shelf was empty. His spreadsheet averaged those ten zeros in, suggested a smaller order, and he expects to sell out again.

The inventory-planner skill in Anthropic's Small Business plugin addresses this directly. It tells Claude to exclude one-off distortions from the sales baseline, the stable four-week rate of units sold per day, wherever they can be identified. Its examples are a single wholesale order, a returned batch, and a stockout period when the item could not sell.

The skill states the rule in bold: "A period of zero sales because there was no stock is not zero demand." Treating it as zero demand is how an item gets under-ordered forever. For Kenji's kibble, the ten empty-shelf days come out of the baseline.